A catering company's backend registers forty agent jobs on Sunday evening, one per event in the coming week, and plans to hand each its instructions later. The developer pictured forty containers springing up immediately and considered spacing the calls out to avoid that.

That is not how Claude Managed Agents treats these calls. A session created with no `initial_events`, the field that seeds a session at creation, is only registered. No work begins, and the sandbox, the container in which the agent's tools execute, is not provisioned. It comes up later, at the point the session first needs it.

The Sunday batch therefore produces forty registered sessions and no sandboxes from the create calls alone. Attached resources are still resolved at creation, so a bad `file_id` on a menu file shows up on Sunday.